**Q: My plan assumes that "MCP support" in the Claude Messages API means full protocol support. Safe assumption?**

No, narrow the plan. The MCP connector, which is in beta, lets a Messages API request reach a remote Model Context Protocol (MCP) server and gives Claude access to that server's tools. Tool calls are currently the only piece of the MCP specification's feature set that the connector supports.

Go through your design and sort each requirement by one test: is it a tool call? If so, it falls within the part of the specification that the connector supports. If it relies on any other MCP feature, the connector does not cover it at present.